Each new client app at a mobile development shop gets its own Slack channel, and the team wants Claude present there with that app's code repository and house instructions. A developer wants to fold this into the kickoff script.

Claude Tag is Claude working as a teammate in Slack. Its access comes in Bundles: named sets of access, such as connectors and repositories, that Claude can use in a channel or workspace. The Claude Tag API has two scopes on an Enterprise Admin API key.

With `write:claude_tag`, the script sets up the channel, changes a Bundle's instructions, repositories, plugins, credentials and domains, and attaches the Bundle. At project end, the same scope detaches the Bundle and removes the channel; it also changes settings. Viewing Slack settings and Bundles takes `read:claude_tag`, which the write scope does not include.